**Fields of a `char_location` citation from Claude**

`char_location` is the `type` value of a citation that points into a plain text document in a Claude API response. It appears in a text block's `citations` list with five other fields: `cited_text`, `document_index`, `document_title`, `start_char_index` and `end_char_index`. For the document "The grass is green. The sky is blue.", the first sentence and its trailing space are cited like this:

```json
{
  "type": "char_location",
  "cited_text": "The grass is green. ",
  "document_index": 0,
  "document_title": "My Document",
  "start_char_index": 0,
  "end_char_index": 20
}
```

The second sentence runs from 20 to 36.